**Q: Claude Platform Compliance API: can I narrow results, or is it one big dump?**

You can narrow them. The Compliance API provides an activity feed, which is a log of security-relevant events across your Claude Platform organization. Admins can fetch activity logs from that feed filtered by time range, by specific users, or by API keys. For example, an admin who wants only one person's activity can filter by that user, and an admin reviewing last week's events can filter by time range.